After a reorganization at a shipping line, three analysts moved to other departments and two new ones arrived. Aisha, who leads the data platform team, wants to see who can do what in the company's SAP HANA database and bring accounts in line with people's current jobs.

Security is one of the eight capability categories in the SAP HANA CLI plugin, which integrates SAP HANA database tools into Claude Code through the Model Context Protocol (MCP). Its security tools cover three areas: user and role management, privilege analysis, and audit logs. Privilege analysis addresses Aisha's question about who holds which rights, and user and role management addresses the account changes. Once the plugin is installed and her connection credentials are configured, she can start with an example request from its Claude marketplace listing: "List all user privileges and run a security audit".